**I thought risk detection emailed us about every flagged session. On our self-hosted Managed Agents server I clicked Run check, saw a flag, and got nothing. Bug?**

That's expected. Emails about flagged sessions go out only when a daily check finds new high-risk ones, so the check must be a daily one, and the sessions must be both new and high-risk.

A few outcomes produce no email at that time:

- The check fails.
- The check reaches the daily spend limit.
- A server restart fails the daily check. The email then waits for the next daily check.